**The image content block (`type: "image"`)**

An image content block, `ImageBlockParam` in the Claude Messages API, has `type: "image"` and a `source` object in one of three forms. A `base64` source carries `data` and a `media_type` of `image/jpeg`, `image/png`, `image/gif` or `image/webp`. A `url` source carries `url`. A `file` source carries `file_id`. With a placeholder for the encoded bytes, a base64 block looks like this:

```json
{"type": "image", "source": {"type": "base64", "media_type": "image/png", "data": "<base64 data>"}}
```